Cleanup scripts that prune old sessions or memory stores can break a dream in progress. In Claude Managed Agents, a dream (research preview) leaves the store and transcripts that it reads untouched, yet it does not shield them from other callers: during `pending` and `running`, only an attempt to archive the dream is rejected with 400. Leave the inputs in place until the job ends. Otherwise, a deleted input session fails the dream with `input_session_unavailable`, and an input store that was archived or deleted fails it with `input_memory_store_unavailable`.